**`claude_desktop_deployment_configuration_updated`**

`claude_desktop_deployment_configuration_updated` is a Compliance API activity type, listed by `GET /v1/compliance/activities`, recorded when an administrator creates or replaces the organization's Claude Desktop deployment configuration. That configuration tells members' desktop apps which inference provider to use and which desktop policies apply. The event holds the resulting provider, status and version; which endpoint settings changed, with the host names they pointed at before and after; which settings that run or read something on members' machines changed; and which non-URL provider, project, account or client settings changed. The configuration content is not recorded.